**Can a failing `post-session` hook mark the session as failed?**

*I want a Claude Code self-hosted session to show as failed if my log upload in `post-session` errors, so I exit 1. The upload can also be slow. Will this work?*

Exiting non-zero won't change the result. The `post-session` lifecycle hook's exit status never affects the session outcome; the runner logs the failure and ignores it. On timing, the runner waits up to `--post-session-hook-timeout-sec` for the hook, and the default is 60 seconds. That limit applies on every session end, including when the runner is shutting down, so set the flag with your upload time in mind. Self-hosted environments are in public beta on Team and Enterprise plans.